`ClaimProcessingService` is the Java class in the illustrative C-to-Java migration of Anthropic's Code Modernization Playbook. It is annotated `@Service` and `@Transactional` and contains a `ClaimRecord` marked `@Data` and `@Builder`. This record replaces a C struct of the same name that stored amounts as `double` and relied on character status codes set with `#define`. The Java version uses `BigDecimal` for money and a `ClaimStatus` type.

```java
@Service
@Transactional
public class ClaimProcessingService {

  @Data
  @Builder
  public static class ClaimRecord {
    private Long claimId;
    private String policyNumber;
    private BigDecimal claimAmount;
    private BigDecimal deductible;
    private BigDecimal coverageLimit;
    private ClaimStatus approvalStatus;
  }
```